A 50% reduction in the time it takes to onboard and train partner food banks is one of the results Anthropic's customer case study attributes to working with Claude. The same passage notes that five more of the largest food banks in the country were then being brought on. The organization behind both points is Ohio's largest food bank and the maker of FreshTrak, Mid-Ohio Food Collective.